MCP servers, Git repositories, web tools, environment variable credentials, and the Files API are all off after you install a self-hosted Claude Managed Agents server. Each of the five features needs a server setting before it works. Set up the ones that your application uses before you create its agents.